**One of the UI elements in my Claude Code mod isn't supported in the Desktop app. Can I show something different depending on which app is displaying the session?**

Yes. Inside your Claude Code mod's hook, check `e.surface` and return a tree that the app can draw. The terminal, the Desktop app and the VS Code extension don't all draw the same render sites and elements, so a tree that works in the terminal can fail to appear elsewhere. Start by looking up your elements in the elements table to confirm which one the app lacks. Then branch on `e.surface` in the hook, keep your usual tree where it's supported, and build the alternative only from elements that app has. While the drawing is missing, the mod's other hooks keep running.